**Once I okay the buy list in the Small Business plugin's restock skill, Claude goes ahead and emails my suppliers, right?**

It shouldn't. The restock skill in Anthropic's Small Business plugin tells Claude not to treat approval of the buy list as approval to send. In its words, these are "Two gates, two decisions." The first approval settles what to order, and the second releases the purchase order (PO) and the vendor email.

The skill also tells Claude never to send a PO or a vendor email without the owner's approval, and it gives a reason for each: "One spends money, the other spends goodwill." After you approve the list, expect to be asked again before anything reaches a supplier.